Three things can contribute to the `anthropic-beta` header when the Anthropic Terraform provider fetches environments. The first is `managed-agents-2026-04-01`, which is sent every time. The second is whatever the provider-level `betas` setting holds. Any further value that this particular lookup needs belongs in the third, the optional `betas` argument on the `anthropic_beta_environments` data source.